Changes across IRB-approved (Institutional Review Board-approved) versions of a clinical trial protocol are recorded with a description of each change and its rationale. While the current amendment has its own Summary of Changes table in the Protocol Title Page, the history goes in a table headed Version, Date, Description of Change and Brief Rationale. In the protocol template of Anthropic's anthropics/healthcare repository, that table is 10.4 Protocol Amendment History.